The Privacy Currency Watch is a reference file, `references/currency-watch.md`, in the privacy-legal plugin (the Privacy Counsel Plugin) of Anthropic's claude-for-legal GitHub repository. It lists the areas of privacy law that are most likely to have moved since model training. Its instruction is that an effective date, threshold or obligation should be verified before anyone relies on it. The last-verified date at the top of the file is 2026-05-10.